A bicycle mechanic drafting a post on winter maintenance has opened with three sentences about the history of his shop, and his middle paragraphs mix chains, brakes and tires together. The `content-creation` skill in Anthropic's marketing plugin (anthropics/knowledge-work-plugins on GitHub) addresses both problems. Its blog introduction has three jobs: hook the reader with a question, statistic, bold claim or relatable scenario; state what the post will cover; and include the primary keyword, the main search term for the post. For the body, the skill asks for one core idea per section, supported by evidence, examples or data. Each section carries a descriptive H2 subheading, and subsections use H3. Under that guidance, chains, brakes and tires would each get their own H2, and the shop history would give way to a hook.